**Given a deployment run object, what's the cleanest way to tell success from failure in code?**

Check which of two fields is filled in. A deployment run is the record that a Claude Managed Agents scheduled deployment (beta) creates for each trigger attempt.

On success, the run holds the `session_id` of the active session it created. Java names that field `sessionId`, PHP uses `sessionID`, and C# and Go use `SessionID`.

On failure, the run carries an `error` object instead, and its `type` describes why session creation was rejected. Examples include `environment_archived_error`, `agent_archived_error` and `session_rate_limited_error`. Those three are examples rather than a complete list, so give your branching logic a default case for other types.